The Safety Cases API returns flagged messages, and these are the single exception to a Compliance API boundary. For Claude Console workloads, and for Claude API workloads authenticated with an API key, no other message content is exposed. Such workloads do produce administrative and resource events in the Activity Feed, but that feed records events only and never contains prompt text or response text.